# Cheat sheet: which lists to send in a Claude Tag Bundle repositories update

A Claude Tag Bundle has a write access list (`repositories`) and a read-only list (`read_only_repositories`) of GitHub repositories. In the Python SDK, `client.beta.organization.claude_tag.bundles.repositories.update(bundle_id, ...)` changes them. The Claude Tag API is in beta and open only to Claude Enterprise organizations.

One rule drives every row: a list you send becomes the whole list, and a list you don't send stays untouched. Each row starts from `repositories` of `["acme-labs/*", "acme/api", "acme/web"]` and `read_only_repositories` of `["acme/docs"]`.

| Goal | Arguments after the Bundle ID |
|---|---|
| Add `acme/mobile` with write access | `repositories=["acme-labs/*", "acme/api", "acme/web", "acme/mobile"]` |
| Remove `acme/web` | `repositories=["acme-labs/*", "acme/api"]` |
| Clear the read-only list | `read_only_repositories=[]` |
| Make `acme/api` read-only | `repositories=["acme-labs/*", "acme/web"], read_only_repositories=["acme/api", "acme/docs"]` |

**When adding,** remember that anything missing from your list is dropped, including an entry that someone created in claude.ai after your read.

**When removing,** first look for access that survives the change, such as a grant from another Bundle.

**When moving,** put both lists in the same request, since they can't overlap.

**When a wildcard is involved,** the table needs an extra step. An `owner/*` entry such as `acme-labs/*` covers every repository that Claude's GitHub App reaches in that GitHub organization. To remove one of those repositories or make it read-only, swap the wildcard for the names you want to keep. Those names count as additions, which organizations with restricted changes can't make, and repositories that the App reaches later are no longer covered.